**Briefing: Claude file creation for spreadsheet and analysis work**

**What it is.** File creation is a Claude feature, announced by Anthropic on September 9, 2025, that returns finished files in response to instructions given in chat.

**Who can use it.** According to an update dated October 21, 2025, the feature became generally available for paid plans, with network and egress controls. Access had been narrower at launch, when it was a preview for Max, Team and Enterprise users and Pro users were due to follow in the coming weeks. Anthropic's editor's note adds that "Max," where the post used it before October 30, 2026, covers what are now the Max and Ultra plans.

**What it builds.** Given a description, Claude creates spreadsheets that have working formulas and multiple sheets. Anthropic's examples are budget templates with variance calculations, project trackers with automated dashboards, and financial models with scenario analysis.

**What Anthropic claimed.** The launch post said that projects normally demanding programming expertise, statistical knowledge and hours of effort become minutes of conversation. It pointed to budget tracking, sales forecasting and customer segmentation analysis as uses.

**What the user still does.** In Anthropic's account, context and strategy come from the user, while the technical implementation falls to Claude. The company said that the private computer environment behind the feature moves Claude from advisor to active collaborator, and that it was heading toward making sophisticated multi-step work accessible through conversation.